# The Grafana MCP Server in the Claude Marketplace

The Grafana MCP Server is a plugin listed in the Claude marketplace on claude.com. Its listing describes it in one line: "An MCP server giving access to Grafana dashboards, datasources, alerting, and more". An MCP server, in this setting, is the component that offers Claude a set of named tools. The plugin can be added from the listing itself, which carries an "Add to Claude" link.

Two of the areas named in that description, datasources and alerting, correspond directly to groups of tool names.

**Datasources.** The tools for this area include `create_datasource` and `check_datasources_health`. The first name uses the singular and the second uses the plural.

**Alerting.** Three tools share the prefix `alerting_manage_` and differ in their last word: `alerting_manage_routing`, `alerting_manage_rules` and `alerting_manage_silences`. A fourth alerting tool, `get_alert_group`, follows a different naming pattern and begins with `get_`.

The words "and more" cover areas that the description does not spell out. One of them is incident and on-call work. The listing names `create_incident` and `add_activity_to_incident` for incidents, and `get_current_oncall_users` for on-call. In that last identifier, "oncall" is written as a single word, with no underscore between its two parts.

All of these identifiers are lowercase, with words joined by underscores.